A developer who points the Claude plugin directory's developer portal at a folder with no manifest can't submit, because validation blocks it with the finding **No plugin.json**. The portal expects the submitted folder to hold the file `.claude-plugin/plugin.json`. Both the repository root and a subfolder of the repository are acceptable locations, as long as the manifest is there. Whichever folder holds that file is called the plugin folder.